The "Retrieval Augmented Generation" module of the Claude Academy course "Claude with Amazon Bedrock" is an implementation guide for production RAG systems, where RAG abbreviates the module's title. Its 10 lessons cover text chunking, embeddings, hybrid search with BM25, multi-index architectures, reranking, and contextual retrieval. The surrounding course teaches using Claude through Amazon Bedrock.